**Domain-specific products built by businesses that use Claude**

Some companies in Anthropic's "Powered by Claude" directory, a curated list of businesses that use Claude, serve a single profession or field. Financial compliance, patent law and education supply three examples.

In finance, Parcha provides AI agents that help fintechs and banks carry out financial crime compliance. The directory files it under Business intelligence. Parcha's listing names Airwallex, Pipe, Flutterwave and IG as users and gives three uses: business due diligence, reducing false positives in AML (anti-money laundering) screening, and real-time verification of documentary evidence.

Patent work is represented by Solve Intelligence, which sits under the Communications tag. It makes AI patent software for intellectual property (IP) teams and legal professionals. Its listing states that over 400 IP teams across 6 continents use the software for patent application drafting, prosecution, claim charts and invention harvesting. The assistant generates first drafts of applications, crafts office action responses, analyzes prior art and streamlines invention capture.

The Education tag covers products for both teachers and learners. MagicSchool is an AI platform built for K–12 (kindergarten through twelfth grade), and its listing says it is used by over 6 million educators. It offers curriculum-aligned tools, district-level safety and AI literacy for students. Notability is a toolkit for note-taking with study features. StudyFetch is an AI-powered learning platform that helps students turn their course content into interactive study materials, flashcards and quizzes.